Over lunch at a coworking space, two developers discover that they are stuck on the same thing. One works for a subtitle-editing studio whose organization is on the claude.ai Team plan. The other builds a garden-planning app alone, with an individual Claude Console account. Both want to pull daily Claude Code numbers into their own charts.

The tool for that is the Claude Code Analytics API, which requires Admin API credentials, and each of them is blocked for a different reason. For the studio, the Admin API isn't available to organizations on the claude.ai Team plan. For the solo developer, an individual Console account can't create an Admin API key.

The solo developer has a clear first step: set up an organization on the Organization settings page of the Claude Console, at `platform.claude.com/settings/organization`.